iOS 26.4 is the earliest version supported on iPhone and iPad, and Android 12 is the earliest on Android, for anyone who wants Claude to make a widget for the Home Screen. The person also needs an individual account on a Pro, Max, or Ultra plan. These are the availability terms that the Claude changelog gave on December 14, 2026, for the beta of Home Screen widgets in the Claude app.